Anyone looking for the authoritative requirements of the Model Context Protocol (MCP) should read the current specification and its changelog, because a proposal preserved as a historical record shows only the design as it was accepted. This applies to the project's governance proposal, which David Soria Parra wrote without a sponsor and which is tied to pull request #931. Created on 2025-07-08, classed as Process and now at Final status, that Specification Enhancement Proposal is SEP-932, "Model Context Protocol Governance". Later protocol changes are not reflected in its text.